Most of the built-in abilities suit the agent Kwame is making to format sheet-music metadata for a choir library, but a few need different treatment from the rest.

The place for such exceptions in Claude Managed Agents (beta, header `anthropic-beta: managed-agents-2026-04-01`) is the `configs` array. It lives in the agent toolset entry, the `tools` item of type `agent_toolset_20260401` that Kwame sends to `POST /v1/agents`. Each object in `configs` picks out one tool by `name` and overrides the default that `default_config` sets for it.

```json
{
  "type": "agent_toolset_20260401",
  "default_config": { "enabled": true },
  "configs": [
    { "name": "bash", "enabled": false },
    { "name": "web_fetch", "enabled": false },
    { "name": "web_search", "enabled": false }
  ]
}
```

The default turns tools on, and `{ "name": "bash", "enabled": false }` reverses that for `bash` alone. Three exceptions take three objects, one per tool. The web tools are among them because they should be enabled only when the job needs the web.